A `page` cursor issued by `GET /v1/compliance/apps/sessions/local/{session_id}/messages`, the Compliance API endpoint for a local session's transcript, has a 24-hour lifetime. The clock starts at the first page of the walk, not at the most recent page fetched. When a session is skipped or interrupted, for example by a 503, and you return to it on a later run, request the transcript from the beginning and omit `page`. A local session is one that runs on a user's machine.